Reusing the key that an application already sends when calling Claude models will not work for the Compliance API. Requests to `/v1/compliance/*` take one of two other key types: an Admin API key, which begins `sk-ant-admin01-...`, or a Compliance Access Key, which begins `sk-ant-api01-...`. Claude Platform on AWS and Claude Models on Google Cloud (Anthropic managed) use platform credentials instead. The key that doesn't apply is the regular Claude API key, `sk-ant-api03-...`.